An administrator at an online tutoring company has forty dormant sessions of a lesson-planning agent and no wish to touch each one by hand. He wants a short script that keeps their working files from aging out on the self-hosted Claude Managed Agents server.

An update session request with no changes resets a session's idle time. With the Python SDK's `client.beta.sessions` methods, he lists the agent's idle sessions and updates each one:

```python
client = Anthropic()

for session in client.beta.sessions.list(
    agent_id="agent_local_011CYm1BLqPXpQRk5khsSXrs", statuses=["idle"]
):
    print(session.id, client.beta.sessions.update(session.id).updated_at)
```

He replaces `agent_id` with his own agent's ID. The `update` call passes only the session ID, and the loop prints each ID with its `updated_at` value. The script must run as an administrator and send its requests to his own server. If the agent is paused, he waits for `paused` and runs it just before unpausing.